**Capacity planning note: where refused Claude requests belong in the forecast**

Our forecast for Claude API traffic began with two columns, successes and errors. Classifier refusals fit neither. A refusal happens when a safety classifier declines a request, and it returns HTTP 200 with `stop_reason` set to `refusal`. Error rates leave it out, so a forecast built on them shows no refusals at all. The sheet now has a third column.

**Rate limits.** Every refused request consumes rate limit, billed or not. With client-side fallback (beta), where the SDK retries on another model, each retry is a further request.

**Spend.** Treating refusals as free would understate the bill. A response that is stopped partway through is billed. Refusals that arrive before any output are billed as well for certain categories.

**Cache writes.** An app that writes its own retry redeems fallback credit to avoid paying for a second cache write. That saving must not be applied to traffic on Claude Haiku 5.5, whose refusals carry no fallback credit.

**Inputs to collect.** Two logs feed the third column: each refusal, and each response that a fallback model served. The alert goes on the difference between their counts.

| Illustrative day | Count |
| --- | --- |
| Refusals logged | 120 |
| Responses served by a fallback model | 104 |
| Gap | 16 |

All 120 refusals on this invented day counted against rate limits, and none appeared in the error rate. The 16 without a matching fallback response are the ones that the alert exists to surface.